**`relay`, `proxy`, `drain_timeout`, and `servers` in the tunnel client config**

Four top-level keys make up the reference `config/tunnel-client.yaml` for a Claude Enterprise MCP tunnel on Docker Compose. `relay` names the tunnel and the connect token file, `proxy` gives the proxy's address, `drain_timeout` is 60 seconds, and `servers` lists route names. Leave `${TUNNEL_ID}` exactly as written.

```yaml
relay:
  tunnel_id: ${TUNNEL_ID}
  token_file: /etc/tunnel-client/connect-token
proxy:
  url: http://mcp-proxy:8080
  allow_non_loopback: true
drain_timeout: 60s
servers:
  - name: docs
  - name: search
```

Once this file and `config/mcp-proxy.yaml` exist, run `chmod 644 config/*.yaml`.